**Using Claude Code without living in a terminal**

A team lead at a logistics company has a mixed group. One developer never leaves her JetBrains IDE, another works in VS Code, a designer avoids command lines entirely, and the build engineer wants AI help inside automated pipelines. The lead assumes that an AI coding tool he saw running in a terminal would suit none of them.

Claude Code is not limited to the terminal. It is also available on the web at claude.ai/code and as a desktop app, either of which gives the designer an option outside the command line. The two developers can use it in VS Code and in JetBrains IDEs. For the build engineer, Claude Code works in CI/CD, meaning automated build and delivery pipelines, with GitHub Actions and GitLab.